Claude Code relies on a system command to open Claude Desktop, and what follows a failure depends on where you started. Inside a session, with `/desktop` or its alias `/app`, you remain in the terminal session. From the shell, `claude --desktop` ends with exit status 1 and omits the `Error:` prefix from its output. Either way, the command that failed is shown in parentheses after the words `Couldn't open Claude Desktop`.